**Worked example: a before/after cache comparison for a Python ticket-routing agent on the Claude API**

A developer receives a change that adds prompt caching to an agent that routes support tickets. The change includes a cache probe, a scratch script that sends one representative request twice with identical bytes. Because the script arrives with the diff, the developer can measure cache usage before and after without relying on the author's word.

`build_request` and `send` are the project's own helpers. `send` makes the Claude API call and returns the response's usage values as a dictionary.

```python
import sys
from project import build_request, send  # the project's own helpers

METERS = ["input_tokens", "cache_creation_input_tokens",
          "cache_read_input_tokens", "output_tokens"]

request = build_request()  # built once, so both sends match
first = send(request)
second = send(request)

for label, usage in (("first", first), ("second", second)):
    print(label, {m: usage[m] for m in METERS})

sys.exit(1 if second["cache_read_input_tokens"] == 0 else 0)
```

The script prints every one of the four usage meters for both sends, not only the cache read.

**Preparation.** The agent has a tool that reassigns tickets. A probe can end up executing the project's tools, and this one mutates state, so the developer points the script at a scratch copy of the ticket system. Both sends are paid calls that consume real tokens, so the run needs approval first.

**Before.** On the old code, which has no caching, the second send shows zero `cache_read_input_tokens` and the script exits with status 1.

**After.** With the caching change applied, a working setup shows `cache_read_input_tokens` above zero on the second send, and the script exits with status 0. The two printouts together form the comparison.